For fast, read-only code search, Claude Code has a built-in subagent type called Explore. When a codebase needs researching before an implementation strategy is presented, the matching type is Plan. Complex multi-step tasks go to general-purpose agents. All three are among the subagent types built into Claude Code, a subagent being a separate Claude instance that works in its own context window and returns only relevant results.